`supportsEffort`, `supportedEffortLevels` and `supportsAdaptiveThinking` are model info fields that version 0.2.49 of the Claude Agent SDK for TypeScript added so that consumers can discover model capabilities. Version 0.2.69 added `supportsFastMode` to `ModelInfo`, indicating whether a model supports fast mode. Version 0.2.72 gave `getSettings()` an `applied` section, which holds the runtime-resolved `model` and `effort` values.